**Model, effort and thinking as one space**

Model, effort and thinking form a single search space when a Claude API workload is tuned for latency on an eval. Each combination of the three is called a configuration, and a measured latency search sweeps them together. The reason is that a larger Claude model at lower effort can beat a smaller one at higher effort on both speed and quality, and the reverse can also happen.